**Which Compliance API activity a file request produces**

Downloading a file's content from the Claude API with `GET /v1/files/{file_id}/content` leaves an entry in Anthropic's Compliance API activity feed, and the type of that entry is `platform_file_content_downloaded`. An upload sent to `POST /v1/files` shows up as `platform_file_uploaded`, while a call to `DELETE /v1/files/{file_id}` shows up as `platform_file_deleted`. To list only the downloads, filter the feed by that type:

```
GET /v1/compliance/activities?activity_types[]=platform_file_content_downloaded
```